An accountant at a small firm is reviewing a landscaping company's books. He wants to find out which customer payments never got recorded and then record them, without looking up the answer in one window and fixing it in another.

NumbersGame MCP, listed in the Claude marketplace and also called Numbers Game, is described as doing this. According to its listing, it connects QuickBooks Online and Xero books to Claude "so you can ask questions about a client's ledger and act on the answers in the same conversation." The ledger is the client's record of accounts and transactions. Once the landscaping company's books are connected, the accountant can ask Claude about that ledger, read the answer, and then ask in the same conversation for the follow-up change, such as creating a payment. The question and the action stay in one thread.